`UntitledMultiSelectEnumSchema` is a TypeScript type defined in SEP-1330, a Model Context Protocol (MCP) proposal created 2025-08-11 for elicitation, where a client asks the user to choose. It describes a multi-select list of plain values with no display titles. `type` is `"array"` and `items` is required, while `title`, `description`, `minItems` and `maxItems` are optional.

```typescript
export type UntitledMultiSelectEnumSchema = {
  type: "array";
  title?: string;
  description?: string;
  minItems?: number; // Minimum number of items to choose
  maxItems?: number; // Maximum number of items to choose
  items: {
    type: "string";
    enum: string[]; // Plain enum without titles
  };
};
```

SEP-1330 is Final and kept as a historical record, so the current MCP specification takes precedence over it.